**Pairing session: a release-notes researcher on Claude Managed Agents (Java SDK)**

Priya was asked for an agent that looks up third-party libraries on the web and summarizes their public release notes. She paired with Tomas, who had built Claude Managed Agents agents in Java before.

"Your last agent had both web tools disabled," Priya said. "Should I copy that?"

"Mine was a general helper," Tomas answered. "General-purpose and open-ended jobs leave `web_fetch` and `web_search` off, and I tell the user how to turn them on. You set `enabled` to true only when the job description itself calls for the web, and yours does."

They wrote this, with classes from `com.anthropic.models.beta.agents`:

```java
var agent = client.beta().agents().create(AgentCreateParams.builder()
    .name("Release Notes Researcher")
    .model(BetaManagedAgentsModel.of("claude-opus-5-6"))
    .system("You look up and summarize public release notes.")
    .addTool(BetaManagedAgentsAgentToolset20260401Params.builder()
        .addConfig(BetaManagedAgentsWebFetchToolConfigParams.builder().enabled(true).build())
        .addConfig(BetaManagedAgentsWebSearchToolConfigParams.builder().enabled(true).build())
        .build())
    .build());
```

"Why two `.addConfig(...)` calls?" she asked.

"One class per tool. The fetch class configures `web_fetch`, the search class configures `web_search`, and each goes in separately."

Priya traced the outer builder. `AgentCreateParams` collects the name, the model, the system prompt and, through `.addTool(...)`, the tools, and the built params go to `client.beta().agents().create(...)`. The model ID is wrapped with `BetaManagedAgentsModel.of(...)`.

"And the environment?"

"That comes later," Tomas said. "In the minimal setup, the web settings and the permission policy sit on the toolset when the agent is created. The environment ID, the async tools setting and the title are supplied when you create a session. A session can override model, system and tools for itself alone with the `agent_with_overrides` form of `agent`, but we don't need that."